How long does a transcript last in Claude Managed Agents (beta)? It persists up to the point when you delete it, since a session is a stateful resource. For zero data retention, abbreviated ZDR, the feature is listed as not eligible, and that includes working with session threads. Only self-hosted Managed Agents under Legacy ZDR falls outside that rule.